**Q: Our offboarding script polls the user profile after removing the EFS mark. What value should it wait for, and when should it give up?**

Watch `programs.efs` (`Programs.Efs` in C# and Go) on the retrieved user profile. After a platform removes the Enterprise Frontier Safeguards (EFS) eligibility mark, the field usually becomes `null` within seconds. The SDKs express that as `None` in Python and Rust, `nil` in Ruby and `Optional.empty()` in Java.

Set the cutoff at 10 minutes. A value that is still present after that means some features might still be in effect, so contact your Anthropic account team.

One case behaves differently: if Anthropic also approved the customer's own application, the field can keep or regain its value, because removing your mark doesn't end that approval.